Deals and coaching feedback can be reached from Claude alongside meeting transcripts and notes. For deals, `list_all_deals` and `list_open_deals` do the listing, one for all deals and one for open ones, while `fetch_deal` handles retrieval. For coaching, the tools are `list_coaching_feedback` and `fetch_meeting_coaching_feedback`. The product that supplies these five tools is Grain, the meeting capture and transcription tool in the Claude marketplace.